# Decision Guide: Browse Files or Look Them Up by ID on the Claude API

The Claude API's List Files endpoint, `GET /v1/files`, can be called in two ways, and a single request has to pick one. The `ids[]` query parameter is mutually exclusive with both `page` and `limit`.

**Browse with `limit` and `page` when you do not know the IDs.** This suits an inventory of your files. The `limit` parameter controls how many items each page holds, from a minimum of `1` to a maximum of `1000`, with `20` used if you omit it. Each response includes `next_page`, an opaque cursor that starts with `page_` and goes into `?page=` on the following request. A null `next_page` marks the end of the results.

**Filter with `ids[]` when you already hold the IDs.** This suits refreshing the metadata for a known set of files. Only files whose `id` is in your list come back. The list may contain up to 100 entries, counted after duplicates are removed. No cursor handling is needed, since the response is always one page and `next_page` is null.

| Situation | Parameters | Pages |
|---|---|---|
| Unknown or complete set of files | `limit`, `page` | Continue until `next_page` is null |
| Up to 100 known IDs | `ids[]` | Always one |
| More than 100 distinct IDs | `ids[]`, split over several requests | One per request |

One behavior affects the `ids[]` choice. An ID that does not resolve to a visible file is left out of the results without any notice, and deleted files are among these. A request for 40 IDs can therefore return fewer than 40 objects.